**Questions from teammates about design systems in Claude**

A design system tells Claude which colors, type and components to use in decks, designs and prototypes. It is in beta on Pro, Max, Ultra, Team and Enterprise plans.

**Do I have to pick one each time?** If your organization has a default, it is already selected when you start a deck or design, and Claude uses it without asking. One exception applies: a design system you already picked on the same device stays selected. With design systems but no default, Claude asks which to use. It reads the overview first, then only the parts your task needs.

**Can I work without one?** Clear every checkbox in + > Design system. The chip under the message box then reads No design system.

**A colleague built one. Why can't I see it?** A new design system is usable only by its creator. They select Share at the top of its page and invite you, and it appears in your menu under Shared with you. Changing it requires edit access.

**Where is the full list?** Settings > Design systems shows your own, those shared with you and those shared with your organization. Manage design systems, at the foot of the + > Design system menu, opens the same page. It has a Usable by column, a Default badge, and a row menu for opening, sharing, renaming or deleting your own. Team and Enterprise owners have a further view under Organization settings > Artifacts.

**Why does last month's deck show old colors?** Each deck or design keeps its own copy of the design system from when it was made. Ask Claude to update it.